**Worked Example: Adapting the Sales Plugin to One Team**

Suppose a sales team starts from the `sales` plugin in Anthropic's anthropics/knowledge-work-plugins repository. In Claude Code, the plugin is installed with two commands:

```bash
claude plugin marketplace add anthropics/knowledge-work-plugins
claude plugin install sales@knowledge-work-plugins
```

As shipped, the plugin helps research prospects, prep for calls, review pipeline, draft outreach and build competitive battlecards. Anthropic's README describes it, like every plugin in the repository, as a generic starting point that grows much more useful when fitted to the way a company really operates. The team makes three kinds of edits.

**Step 1: tools.** Connectors wire Claude to external tools through MCP servers, and a plugin keeps its tool connections in `.mcp.json`. The `sales` plugin lists Slack, HubSpot, Close, Clay, ZoomInfo, Notion, Jira, Fireflies and Microsoft 365. The team's own stack may differ from that list, so it edits `.mcp.json` to point at the specific tools it uses.

**Step 2: context.** Skills, kept in the `skills/` folder, hold domain knowledge that Claude draws on automatically when relevant. The team writes its company's terminology, org structure and processes into those skill files. The purpose, in the README's words, is "so Claude understands your world."

**Step 3: workflows.** Skill files also carry step-by-step instructions. Where the team prepares for a call differently from the generic method, it modifies the skill instructions to match. The README's standard is how the team actually does things, "not how a textbook says to."

One edit lands in a JSON file and two land in skill files. None of them requires code or a build step.